An embedded Zoom meeting needs a DOM element to live in, and that element is passed as `zoomAppRoot`. In the example from the partner-built Zoom plugin's `zoom-meeting-sdk-web` skill, the value is `document.getElementById('meetingSDKElement')!`. Alongside it the example sets `language: 'en-US'`, `patchJsMedia: true`, `leaveOnPageUnload: true` and `customize: { video: { isResizable: true, popper: { disableDraggable: false } } }`. All of these options go to `client.init()`, the initialization call of Component View in the Zoom Meeting SDK for Web.